Four things can be set at the top of a legacy Cowork command, each optionally: the short text that `/help` displays (`description`, kept under 60 characters), the tools available to it (`allowed-tools`, a string or an array), a model override (`model`, one of `sonnet`, `opus` or `haiku`), and a hint for argument autocomplete (`argument-hint`). The YAML frontmatter block itself may also be omitted. Per the create-cowork-plugin skill from Anthropic, these settings head a Markdown file stored at `commands/command-name.md`.